**Worked example: one risky transaction, start to finish**

This walkthrough follows a case through the fraud-review agent in the Claude Cookbook's MongoDB Atlas recipe, a Python notebook for Claude Managed Agents. The agent model is `claude-haiku-5-5` by default, and the `COOKBOOK_MODEL` environment variable overrides it.

**Retrieval.** The agent loop and sandbox run on Anthropic's side. The agent needs data about a transaction stored in Atlas, and that data travels along a path owned by the developer's application. At no point does the database credential appear in the agent context or the sandbox.

**Reasoning.** The agent works over what MongoDB returned and forms a view of the case.

**Pause.** Suppose the call is a risky one. The agent stops at `requires_action`, the native Managed Agents gate that pauses an agent for a human, and waits for a person to weigh in.

**Write-back.** Once the gate is resolved, the agent's verdict goes back to MongoDB. The decision is stored in the same cluster that supplied the evidence, and so is an append-only audit trail. That single cluster serves as system of record and audit backbone together.

**The same case in CI.** An automated run has no reviewer to answer the pause. For that setting the notebook offers a switch:

```bash
export AUTO_APPROVE=1
```

With `AUTO_APPROVE=1`, the human gate is resolved deterministically, which lets a CI run get past the point where a person would otherwise respond.